**Shell commands are the only thing I want to sign off on. Do I have to put the entire toolset on `always_ask` and approve everything else too?**

That isn't necessary in Claude Managed Agents (beta). Leave the agent toolset's default at `always_allow`, under which calls run without a check, and add a single override that puts `bash` on `always_ask`, under which each call waits for your approval. In Python, the configuration is:

```python
tools = [
    {
        "type": "agent_toolset_20260401",
        "default_config": {
            "permission_policy": {"type": "always_allow"},
        },
        "configs": [
            {
                "name": "bash",
                "permission_policy": {"type": "always_ask"},
            },
        ],
    },
]
```

Pass this list as `tools` when you create the agent. The `default_config` block covers the full toolset, and the `configs` entry replaces that default for `bash` alone, so confirmation is required before any bash command runs.